In a birdwatching app's team wiki, every Claude feature gets a three-line reference card. The card for the mode where Claude chooses its own reasoning depth reads "eligible for everything, no conditions," and a reviewer suspects it was shortened too far.

The feature is adaptive thinking, in which Claude determines per request whether to think and for how long. Its data handling entry has two separate statuses and one endpoint. For zero data retention, the status is "Eligible", with restrictions that apply to Covered Models. For HIPAA, the status is "Eligible". The applicable endpoint for both is `/v1/messages`.

The corrected card keeps the caveat on the line where it belongs:

```text
Zero data retention: Eligible (restrictions apply to Covered Models)
HIPAA: Eligible
Applicable endpoint: /v1/messages
```